AWS's Amazon Bedrock pricing page is a pricing reference for anyone calling Claude through `bedrock-runtime`, the Bedrock endpoint that serves the `InvokeModel` and `Converse` APIs with AWS event-stream encoding. Its URL is https://aws.amazon.com/bedrock/pricing/. The page belongs to AWS and lives on the `aws.amazon.com` site. It is a different document from the Bedrock pricing guide, which AWS keeps in the Bedrock user guide on `docs.aws.amazon.com`.